**Tool reference: the MotherDuck integration for Claude**

The Claude marketplace listing for MotherDuck names fifteen tools. The listing gives them as one list of names without descriptions. The groups below are arranged by name for easier study.

*Listing and search tools (five)*

- `list_databases`
- `list_shares`
- `list_tables`
- `list_columns`
- `search_catalog`

Four of these five names begin with `list_`, and `search_catalog` is the exception.

*Query tools (two)*

- `query`
- `query_rw`

*A further tool (one)*

- `ask_docs_question`

*Dive tools (seven)*

- `get_dive_guide`
- `save_dive`
- `read_dive`
- `update_dive`
- `delete_dive`
- `list_dives`
- `share_dive_data`

The last group is the largest, with seven of the fifteen tools. It relates to Dives, the interactive visualizations that the MotherDuck integration can create. According to the listing, a Dive lets a user save an answer and share it with a team, and it stays current with the latest data.

One naming detail helps in keeping the groups apart. `list_dives` begins with `list_` just as `list_tables` and `list_columns` do, but it belongs with the Dive tools. `list_shares` and `share_dive_data` both contain the word "share", and only the second is among the seven Dive tools.